Running the prompt audit, a review that finds text written for a different model, paid off twice in Anthropic's support-desk evaluation of a move from Claude Opus 4.8 to Claude Opus 5. Unaudited, the old prompts cost more per ticket on Claude Opus 5 and accuracy did not change. Audited, they made Claude Opus 5 cheaper than the unaudited version and also more accurate, by a margin outside the noise. In Claude Code the audit is `/claude-api prompt-audit`.